`add-to-pipeline` (Add to Pipeline) is the skill in the Leadfeeder plugin for Claude that tags a company, adds it to a list in Leadfeeder, or does both. It is used when the user wants to action a company. Example requests include "tag Acme as Hot Lead", "add Acme to my DACH-Enterprise list" and "mark Acme as Tier-1".